`credentials/<profile>.json` and `configs/<profile>.json` are the files that interactive sign-in produces in Claude's `ant` CLI, each named after the profile (the name under which a sign-in is stored). Signing in with `ant auth login` writes credentials to the first file. The second is created the first time you sign in under that profile. The CLI stores the credentials under `$ANTHROPIC_CONFIG_DIR`, and the default for that location differs from one operating system to another.